"Reasoning is scratch work, so I leave it out," says the developer of a garden planning assistant. Her size check removes every piece of Claude's reasoning from a conversation before measuring what remains.

That shortcut drops something the Claude API counts. Under the rules of the token counting endpoint, thinking in the current assistant turn does count toward input tokens. Thinking here means Claude's reasoning, held in `thinking` content blocks. Only blocks from previous assistant turns are treated differently by model: they count on models that keep all prior turns, while on models that keep only the last turn the API strips them and they do not count.

She should leave the blocks in place and pass the conversation to `client.messages.count_tokens` in the Python SDK, naming the model that will handle it. The returned `input_tokens` value estimates the input size before the message is sent.